# What a verifier trusts in the Access Transparency log

The transparency log (beta) is part of Access Transparency on Claude Platform, which is available to eligible customers. It is an append-only, signed record of your organization's `anthropic_access` and `cmek_preserve` events, read through the Compliance API. A checkpoint is a signed statement that commits to every entry so far through a Merkle tree root hash.

Verification happens on infrastructure you operate, and it begins by trusting nothing that the API returns. Two values in your own hands anchor every check. One is the origin string, which you build from your organization UUID as `axt.anthropic.com/<your organization UUID>`. The other is the checkpoint your previous run saved.

A complete run has eight steps, in this order:

1. Fetch the verifier key set.
2. Establish the latest checkpoint.
3. Check that checkpoint's origin line.
4. Verify its signatures.
5. Prove that the log only grew by appending.
6. Prove that each event is included.
7. Re-check events you saw earlier.
8. Save the verified checkpoint and a record of every verified event.

Step 2 depends on whether you have history. A first run has nothing saved, so it reads the checkpoint endpoint. Each later run asks for a consistency proof starting from the tree size it saved, and that one response delivers both the proof and the latest checkpoint.

Step 3 is where the first anchor is applied. The checkpoint's first line must equal your derived origin byte for byte. When it differs, the checkpoint is rejected on the spot, and its signatures are never examined.

Step 8 renews the second anchor. The stored checkpoint and event records serve as your evidence, and the next run starts from them.